# Troubleshooting: Claude Tag declines to answer in a Slack channel with guests

**Symptom.** You mention `@Claude` in a Slack channel, and Claude Tag (Claude working inside Slack) replies with this notice instead of an answer:

> Claude doesn't respond in channels that include guests. You can remove the guests from this channel (Channel details -> Members -> filter by "guests"), or a claude.ai organization owner can allow it in Claude Tag settings under Advanced -> "Allow Claude to work in channels with guests".

**Cause.** Two conditions hold together. At least one member of the channel is a Slack guest account, and your organization restricts Claude in channels that include guests. That restriction is the default.

**Fixes.** Any one of these gets replies going again:

1. Remove the guests. Open **Channel details** → **Members** and filter by "guests". A guest's Slack profile also carries a **guest** badge.
2. Continue the conversation in a channel that has no guests.
3. Ask an owner of your claude.ai organization to change the guest setting for this channel. The owner can let Claude reply with only the channel's own setup or with full access. If you don't know who the owners are, ask whoever set Claude up in your workspace.

**Limit of the third fix.** The owner's setting brings back replies, but workspace search stays unavailable. Claude can't search the workspace from a channel that includes guests, even where it's allowed to respond. The first two fixes restore search along with replies.

**Check.** Mention Claude in the channel. A reply means the fix worked.